For Cowork and Claude Desktop, the Claude for Legal dashboard template in Anthropic's claude-for-legal repository specifies an HTML artifact. It is self-contained, a single file with inline CSS, and it uses no external dependencies, no CDN and no npm. Tables are HTML `<table>` elements with `data-sort` attributes and a small inline JS sorter. Charts are inline SVG, or Unicode block characters for bar charts. JavaScript stays minimal, covering sorting and filtering and nothing else.